**Tool names in the Demographic and Health Surveys MCP, compared by prefix**

The Demographic and Health Surveys (DHS) MCP on the Claude marketplace gives AI tools a way to query the public aggregate-indicator API of The Demographic and Health Surveys Program. It provides 14 tools. Each name contains `dhs` and opens with one of four verbs, which makes the prefix a convenient way to sort them.

| Prefix | Count | Tools |
|---|---|---|
| `list_` | 9 | `list_dhs_countries`, `list_dhs_surveys`, `list_dhs_indicators`, `list_dhs_tags`, `list_dhs_survey_characteristics`, `list_dhs_datasets`, `list_dhs_publications`, `list_dhs_geometry`, `list_dhs_data_updates` |
| `search_` | 2 | `search_dhs_indicators_by_text`, `search_dhs_indicator_data` |
| `get_` | 2 | `get_dhs_indicator_profile`, `get_dhs_data_availability` |
| `resolve_` | 1 | `resolve_dhs_filters` |

The listing tools are the largest group, with nine of the 14 names. The other five tools are divided among the `search_`, `get_`, and `resolve_` prefixes.

Several names look alike and are easy to confuse. Four of them refer to indicators: `list_dhs_indicators` and `search_dhs_indicators_by_text` use the plural, while `get_dhs_indicator_profile` and `search_dhs_indicator_data` use the singular. The word `data` appears as a separate element in `search_dhs_indicator_data`, `get_dhs_data_availability`, and `list_dhs_data_updates`, and `list_dhs_datasets` is a different tool from all three. In the same way, `list_dhs_surveys` and `list_dhs_survey_characteristics` are two distinct tools.

One property is stated for the MCP as a whole and not for a particular tool. Its Claude marketplace listing says that all results include an appropriate citation, made up of the survey, the country, and the year.